**`initial_events` limits on Amazon Bedrock**

`initial_events` is an optional array in the body of `POST /anthropic/v1/sessions`, the beta endpoint that creates Claude Managed Agents sessions on Amazon Bedrock. It supports only `user.message` events, at most 50, and processes them in order. A null value counts as absent. The `content` of each event is an array of blocks of type `text`, `image` or `document`.

```json
{
  "agent": "<agent ID>",
  "environment_id": "<sandbox ARN>",
  "initial_events": [
    {
      "type": "user.message",
      "content": [{"type": "text", "text": "Summarize the project plan."}]
    }
  ]
}
```